Claude Code's keybindings file (`~/.claude/keybindings.json`) recognizes four groups of modifier names:

* `ctrl` or `control` means the Control key.
* `shift` means the Shift key.
* `alt`, `opt`, `option` or `meta` means Alt on Windows and Linux and Option on macOS.
* `cmd`, `command`, `super` or `win` means Command on macOS, the Windows key on Windows and Super on Linux.

Names within a group are interchangeable. The last group carries a condition: Claude Code detects it only when the terminal reports the Super modifier.